The beta SDK client `AnthropicAWS` connects an application to Claude Platform on AWS. Its name changes with the SDK language:

```
TypeScript  AnthropicAws
C#          AnthropicAwsClient
Go          anthropicaws.NewClient()
Java        AwsBackend
PHP         Anthropic\Aws\Client
Ruby        Anthropic::AWSClient
Rust        aws::Client
```

Amazon Bedrock has separate clients. The `bedrock-mantle` offering uses `AnthropicBedrockMantle`, and the `bedrock-runtime` offering uses `AnthropicBedrock` or the Bedrock SDK.